"Token Storage Best Practices" in the Zoom plugin's authentication guide, part of Anthropic's knowledge-work-plugins repository, gives two things to do and two to avoid with Zoom OAuth tokens. Tokens should be encrypted at rest, and web apps should use secure, httpOnly cookies. They should not be put in `localStorage` or written to logs.

```javascript
// DO: Encrypt tokens at rest
const encryptedToken = encrypt(accessToken, encryptionKey);
await db.tokens.save({ userId, encryptedToken });

// DO: Use secure, httpOnly cookies for web apps
res.cookie('zoom_token', accessToken, {
  httpOnly: true,
  secure: true,
  sameSite: 'strict',
  maxAge: 3600000
});
```